**One token exported for everything**

To save time, a backend developer put her account-wide code hosting token and cloud keys in her shell profile. Every AI tool helper she launches finds what it needs, and she never configures anything twice.

Those helpers are local Model Context Protocol (MCP) servers, and a locally launched server may inherit the environment of whatever launched it. Each of them can potentially read all her secrets.

Each server should get only its own narrowly scoped credentials through per-server config, with nothing inherited from the shell and nothing reused. She removes the exports from her profile, issues each server its own token with the smallest scope that works, such as a fine-grained access token limited to one repository, and passes it through the per-server environment configuration in her MCP client's config file. For long-lived secrets, she prefers the operating system's secret store where her client supports referencing it.